**Telling Claude Code's traffic from an add-on's traffic**

To understand a slow session, Wen counts outgoing web requests. She wants two tallies: requests that Claude Code makes itself, and requests that installed add-ons make.

An `http.fetch` hook in a Claude Code mod (a plugin with hooks) can separate them. When `next.origin` is `{ plugin: 'engine', tier: 'core' }`, the event is one of Claude Code's own requests, such as a model request, and not a mod's `$.http.fetch` call.

```js
const isOwnRequest =
  next.origin.plugin === 'engine' && next.origin.tier === 'core'
```

Two conditions apply. These events require Claude Code v2.1.321 or later. Also, where the built-in guard is loaded, such as on a Team or Enterprise login, the hook doesn't get these events unless the mod counts as the organization's. If Wen's tally of Claude Code's own requests stays at zero, she should check her version and whether the guard is loaded.